**`api/main.py` and `api/merchant.py` in ACME Tickets**

`api/main.py` in the entertainment example of anthropics/commerce-agents defines the routes for holds, the waitlist, the wallet, transfers and demo returns. It is also where notices from the ticketing engine reach the agent as app events. `api/merchant.py` covers the merchant side, serving the upcoming shows for the overview and the `/pacing` read.